**Detecting a refusal in a streamed thread turn (C#, Go, Java, PHP)**

To notice that a streamed turn ended with `stop_reason: "refusal"`, inspect the events as the stream delivers them. With the SDK helper for Claude API message threads (a beta that continues a server-held conversation), checking the last message afterward misses it in four languages. You get the preceding turn's response instead, and on a first turn you get nothing. The accessors that behave this way are `$thread->lastMessage()` in PHP, `thread.lastMessage()` in Java, `thread.LastMessage()` in Go and `thread.LastMessage` in C#.